A real-estate analytics company runs Claude Message Batches for market reports and handles unfinished ones in a cleanup job scheduled a day after each batch ends. The developer assumed the clock on continuing began when the batch finished.

For Resumable Messages (beta, header `resumption-2026-10-08`), the resumption token, which lets a paused turn continue, lives for 24 hours counted from the moment its own response completes. A response that finished early in a long batch has already used part of that window, so its token can expire shortly after the batch ends.

The fix is to drop the delay and create the follow-up batch as soon as results are in hand. Validity matters only at the moment the new batch is created, so the company doesn't need the token to last while that batch is being processed.